# Real Bullet Lists in the `docx` JavaScript Library

The resume-generator demo in Anthropic's `anthropics/claude-agent-sdk-demos` repository includes a docx skill whose tutorial, `docx-js.md`, teaches Claude to produce Word files with the `docx` library. Its rule for lists has no exceptions: always build them through the `numbering` config and never type a unicode bullet. Both `new TextRun("• Item")` and `new SymbolRun({ char: "2022" })` are marked wrong, because they create fake lists that don't work properly instead of real Word lists.

A real list has two parts. The first is a definition, which lives in the Document's `numbering: { config: [...] }` array. Every entry there carries a `reference`, which is the name of the list, and a `levels` array that describes each level's format, marker text, alignment and indent. The second part is the paragraph, which becomes a list item when its `numbering` property names that reference and a level.

```javascript
const doc = new Document({
  numbering: {
    config: [
      { reference: "bullet-list",
        levels: [{ level: 0, format: LevelFormat.BULLET, text: "•", alignment: AlignmentType.LEFT,
          style: { paragraph: { indent: { left: 720, hanging: 360 } } } }] }
    ]
  },
  sections: [{
    children: [
      new Paragraph({ numbering: { reference: "bullet-list", level: 0 },
        children: [new TextRun("First bullet point")] })
    ]
  }]
});
```

The "•" character does appear in this code, but only as the level's `text` in the definition; the `TextRun` holds just the item's words. The tutorial marks one detail of the definition as critical: `format` must be the constant `LevelFormat.BULLET`, not the string "bullet". Paragraphs placed among the children of a `TableCell` can point to the same reference, which puts bullet points inside a table.